During a check of a Claude Enterprise MCP tunnel, an install may print a fingerprint that an Owner can't find under **Certificates**, or it may print nothing. Ask whether that install has connected to this tunnel at any time. If it has, its proxy can be using an earlier certificate authority (CA) that the command doesn't print, and the engineer adds the old CA fingerprint from your records to the expected list.